Before any model takes an eval, you read each input, such as a project report, and record the right answer yourself, just as a teacher prepares the answer key ahead of an exam. Grading code later holds each model's output up against what you recorded. Once a person has supplied expected answers this way, the cases form what Claude Academy's Introduction to Evals course calls a labeled set.